**Timeline: when design-space-explore loads each reference file**

The `design-space-explore` skill in the Claude for Manufacturing plugin creates variants of an existing Autodesk Fusion model. It ties four reference files to particular steps of a run, and Claude loads each one as the run reaches that point.

**Step 1.** Claude opens `reference/cad-adapter.md`. The file covers the CAD backend that sits behind the skill's interface, along with connector behaviors that should be read before any call is made. Fusion desktop, with the document open, is the only backend the skill supports.

**Step 2.** Claude loads `reference/parametric-check.md`. This load is unconditional: it happens on every run, ahead of any generation. The parametric check asks whether the parameters the engineer wants to vary actually drive the geometry, and the skill stops and says so if they do not.

**Steps 3 to 7.** `reference/variant-generation.md` spans this whole stretch. It guides confirmation of the variant plan, the generation of the batch and the manifest that describes the results. The plan means the parameters, their ranges and the resulting count, all agreed with the engineer before anything runs.

**Steps 4 and 7.** At these two points Claude also consults `reference/adapt-prior-model.md`. Its procedure has four parts: open the base, save it as new, apply the changes, then confirm that the base was left untouched. Step 7 of the skill is the rule that the base model is never modified in place, so every variant is a new document or a clearly named configuration.